**Q: My Claude Code hooks log subagent activity. As far as I know, a hook only fires when a subagent finishes, and I can't tell which agent it was. Still true?**

Neither limit has held since November 2025. Claude Code 2.0.42 (November 15, 2025) added two fields to `SubagentStop` hooks: `agent_id` and `agent_transcript_path`. They give your hook an identifier for the agent and the path to its transcript. Three days later, Claude Code 2.0.43 (November 18, 2025) added the `SubagentStart` hook event, covering the start of a subagent as well as the stop. That release also helped with tool-level logging by adding a `tool_use_id` field to the `PreToolUseHookInput` and `PostToolUseHookInput` types.